Web search inside a Claude Managed Agents session is charged at the standard rate of $10 USD per 1,000 searches. That is the same price the web search tool carries on the Claude API, and it comes in addition to the session's token and runtime charges. An agent that triggers 100 searches during a session therefore adds $1 USD in search fees. On Amazon Bedrock, AWS bills Managed Agents usage, so Anthropic's session rates don't apply there.